# CORS and MCP connectors in the Claude for M365 add-in

Cross-Origin Resource Sharing (CORS) is the browser mechanism by which a server uses response headers to let a page from another origin call it. It matters for the Claude for M365 Office add-ins on third-party platforms because the add-in reaches each connector, an MCP (Model Context Protocol) server, through the browser on the user's machine.

This explains a result that often confuses admins. A server can work in Claude Desktop or Claude Code and fail in the add-in, since those two apps don't enforce CORS. Success in either app is no evidence that the server sends the headers the add-in needs. The server has to be checked against the add-in's CORS requirements for connectors.

Missing CORS headers are one of four causes behind the errors "Failed to fetch", "Load failed", and "timed out", each of which signals that the browser handed the add-in no response. The other three are a blocked host, an `http` address, and a slow server. The wording of the error doesn't settle which cause applies, so all four need checking. For the blocked-host case, two hosts must be on the network allowlist: the MCP server's and its authorization server's.

The authorization server comes up again during sign-in. When a user selects "Connect" and the attempt ends in an error, the message is shown on the card that "Connect" opens, and the connector list doesn't display it. Diagnosis has two parts: the MCP server is compared with the OAuth sign-in requirements, and its authorization server is compared with the CORS requirements for connectors.